Unsupported statements can be stripped from a draft by having Claude review its own work. For a product launch press release, the prompt first limits Claude to the supplied product briefs and market reports, then asks for a direct quote behind every claim, and adds:

```text
If you can't find a supporting quote for a claim, remove that claim from the press release and mark where it was removed with empty [] brackets.
```

The empty brackets show where something was dropped. This find-a-quote-or-retract check after generation belongs to verifying with citations, a strategy against hallucination.